**Q: I've got one organization-scoped Claude key and a Python service that mostly talks to a single workspace. Must I repeat the workspace ID at every call site?**

A: You can set it once. With a Developer API key scoped to the organization, every Claude API request must carry the `anthropic-workspace-id` header, and the Claude Python SDK can add it for you. Pass `default_headers` to the client and all of its requests include it:

```python
workspace_client = Anthropic(
    default_headers={"anthropic-workspace-id": "wrkspc_01AbCdEfGhJkLmNpQrStUvWx"},
)
```

To name the workspace on a single request, use `extra_headers`:

```python
client = Anthropic()
message = client.messages.create(
    model="claude-opus-5-6",
    max_tokens=1024,
    messages=[{"role": "user", "content": "Hello, Claude"}],
    extra_headers={"anthropic-workspace-id": "wrkspc_01AbCdEfGhJkLmNpQrStUvWx"},
)
```

A key scoped to one workspace can skip the header. Admin API requests refuse it.